**Q: No portfolio platform connected. Does alts-brief stop?**

It keeps going. The alts-brief skill in Anthropic's Claude for Financial Advisors plugin reads the liquid book and the investment policy statement (IPS) target from Orion Connect, Addepar or Envestnet. If the reads for all three return `NOT CONNECTED`, Claude is told to fail gracefully. It says that no platform is connected, offers the manual fallback (paste, upload, or skip), and continues to the brief. The liquid and IPS figures are marked "— pending [source]", a marker meaning that nothing has answered for the figure yet, with the bracket naming what would supply it, such as the platform that is not yet connected.